**What exactly does "the session's organization" include?**

*I assumed it meant only the workspace where my Managed Agents session was started, so I've been treating our staging workspace's key as foreign in sandbox code.*

The term is wider than that. Under the Claude API restrictions for cloud sandboxes with `limited` networking in Managed Agents (beta), the session's organization is the Claude organization that runs the session, with all of its workspaces included. If staging is a workspace of that same organization, its key counts as a key from the session's organization. Reading a session from the sandbox is not affected with such a key. It isn't a blanket pass, though: some calls, such as deleting a memory store, fail from a limited sandbox with a key from any organization.